Marta runs a small tool that lists her team's past agent conversations, built on the TypeScript Agent SDK (`@anthropic-ai/claude-agent-sdk`). Many rows read "fix this" or "try again", so she keeps a spreadsheet that maps session IDs to sensible names.

The SDK's `renameSession()` function can replace the spreadsheet. It renames a session, identified by its UUID, by appending a custom-title entry. Its signature is `renameSession(sessionId: string, title: string, options?: SessionMutationOptions): Promise<void>`.

```typescript
import { listSessions, renameSession } from "@anthropic-ai/claude-agent-sdk";

const [latest] = await listSessions({ dir: "/path/to/project", limit: 1 });

if (latest) {
  await renameSession(latest.sessionId, "Invoice rounding bug");
}
```

Both `sessionId` and `title` are required. The `title` must be non-empty after trimming whitespace, so Marta's form should refuse an empty string or a string of spaces before making the call.